# Code review: API key handling in a remote MCP server for Claude

**Change under review:** a remote MCP (Model Context Protocol) server that will be added to Claude as a custom connector with a static credential, meaning a fixed API key that Claude sends on every call. The setup guide in this change tells people to use:

```
https://mcp.example.com/mcp?apiKey=YOUR_KEY
```

The server also looks up "the current user" from that key.

**Comment 1 (blocking): take the key out of the URL.** Don't read tokens from query parameters such as `?apiKey=` or `?token=`. URLs get recorded in server logs, proxies, and browser history, and the MCP authorization specification prohibits access tokens in the query string.

**Comment 2 (blocking): read it from a request header.** For example:

```
x-api-key: YOUR_KEY
```

Standard authentication header names such as `authorization`, `x-api-key`, and `x-auth-token` work for every connector. If we want a nonstandard name, Anthropic has to approve it, so we would need to write to `mcp-review@anthropic.com` first. Using `x-api-key` avoids that step.

**Comment 3 (blocking): the key isn't a user identity.** On Claude Team and Enterprise plans, all members' requests arrive carrying one and the same key, so the lookup can't tell colleagues apart. If these tools have to act as the individual user, this server needs OAuth instead of a static credential. If they don't, remove the lookup.

**Comment 4: finish the setup guide.** The person adding the connector in Claude has to type the credential in. Tell them two things: which header name to use, and where they obtain the key.